**Is there a way to make Claude Code keep going until my tests pass?**

Yes. Claude Code has a `/goal` command that takes a completion condition, meaning a statement of what has to be true for the work to count as finished. All tests passing is the standard example. After you run `/goal` with that condition, Claude loops across turns and keeps working until the condition becomes true. In the terminal it looks like this:

```
/goal the tests pass
```

The condition you supply is what ends the loop, so Claude does not stop after a single turn while the goal is still unmet.